Two routes lead to a working browser agent on the Claude API. On the manual route, your code receives Claude's browser calls, runs them in sequence, and writes one result per call. The other route is the recommended first choice if you write Python or TypeScript: a class shipped in those SDKs that the tool runner can drive. It is the browser toolset class, and it is in beta, even though the underlying `browser_toolset_20260801` tool needs no beta header.